Deciding which unidentified TRES addresses to label first is easier when the counterparties with the largest volume are listed at the top. A network column helps too, by narrowing down the chain an address is on. Both aids are found in "Address details", the reference tab that the tres-export-3rd-party-contacts skill of the TRES Finance plugin for Claude Code includes next to its import-ready "Contacts" tab.